**Briefing: OAuth Scopes for Zoom Billing Endpoints**

This briefing covers Zoom Billing as listed in the granular scopes reference of the Zoom plugin for Claude (`partner-built/zoom-plugin` in Anthropic's knowledge-work-plugins repository). A granular scope is the OAuth permission string matched to a specific endpoint.

**Where `:admin` is listed.** Five read endpoints offer both `:master` and `:admin`:

- Get account plan information: `billing:read:plan_information`
- Get invoice details: `billing:read:invoice_details`
- Get billing information: `billing:read:billing_information`
- List billing invoices: `billing:read:list_invoices`
- Get plan usage: `billing:read:plan_usage`

Every other Billing endpoint has a `:master` scope and nothing else.

**Base plans.** Subscribing an account to a plan uses `billing:write:subscribe_plan:master`. Updating a base plan uses `billing:update:plan:master`, and cancelling one uses `billing:update:cancel_plan:master`.

**Additional plans.** A subaccount is subscribed with `billing:write:subscribe_additional_plans:master`. An account's additional plan is updated with `billing:update:additional_plans:master`, and additional plans are cancelled with `billing:update:cancel_additional_plans:master`.

**Invoice files.** Two endpoints, Download an invoice file and Download an invoice file (v2), are listed with one shared scope, `billing:read:download_invoice_file:master`.

**Reports, renewals and billing details.** Subaccounts' billing invoice reports are downloaded with `billing:read:download_invoice_reports:master` and deleted with `billing:delete:invoice_report:master`. List upcoming renewal accounts needs `billing:read:list_upcoming_renewal_accounts:master`. Billing information can be read under `:admin`, but updating it is listed only as `billing:update:billing_information:master`.